**Questions and answers on symmetry, extremes and bounds in the math-olympiad plugin**

These answers describe the advice in solver_heuristics.md, a reference file for solver subagents in the math-olympiad plugin of Anthropic's claude-plugins-official repository.

*Which olympiad-specific moves does the file list?*
It names finding the invariant of a process (parity, sum, product modulo something), picking an extremal object (the largest, smallest or leftmost), double counting (incidences, edges, sums over pairs), 2-coloring or parity, and smoothing. Smoothing is for inequalities, where two variables are moved closer together or further apart to see how the expression changes.

*When may a solver order the variables?*
Assuming x≤y≤z without loss of generality is allowed for a problem symmetric in x, y, z, on the condition that the conclusion is also symmetric.

*Is the symmetric configuration usually the best one?*
Not when the answer involves √n or log n. Such answers often come from a non-symmetric structure, and the diagonal, identity or "natural" choice frequently turns out to be the worst case. A pure-reasoning solver should ask what happens if gaps are spread out instead of clustered, or if the extremal sequence is not constant or linear. A deep-mode agent should first brute-force n=3..8. A formula of n+c√n rather than cn points to blocks of size √n.

*How does a solver find out that a bound is loose?*
The Look Back phase, which follows a completed proof, asks for the extremal case whenever ≤ N was proved and the answer is exactly N. If none can be found, the bound might be loose.

*What else does Look Back ask?*
It asks whether small cases such as n=3 match the formula, whether a second proof exists (a verification, and often shorter), and which hypotheses were actually used, since the real theorem may be stronger.